**AI Fluency Index: augmentative use**

The AI Fluency Index, Anthropic's February 2026 study of Claude.ai conversations, found that the most common expression of AI fluency was augmentative. The term means treating AI as a thought partner instead of delegating the work entirely. Augmentative conversations exhibited more than double the number of AI fluency behaviors seen in quick, back-and-forth chats. Anthropic noted that the finding was in line with its Economic Index.